`run()` and `handle_item()` are the two methods of `EnvironmentWorker` for self-hosted Claude Managed Agents (beta). `run()` (Go: `Run()`) keeps going indefinitely and picks up sessions as they arrive. `handle_item()` (TypeScript: `handleItem()`; Go: `HandleItem()`) takes one work item that a poller already claimed, whether `ant beta:worker poll --on-work` or your own code, and returns when the worker finishes with its session. It accepts `work_id`, `session_id`, `environment_id` and `work_secret` (TypeScript: `workId`, `sessionId`, `environmentId`, `workSecret`; Go: `WorkID`, `SessionID`, `EnvironmentID`, `WorkSecret`). Any value you omit is read from the matching `ANTHROPIC_*` environment variable.